**Glossary for multiagent sessions in Claude Managed Agents**

Claude Managed Agents is in beta (header `managed-agents-2026-04-01`). These terms describe a session in which one agent hands work to others through the `multiagent` block of its definition. The settings named here belong to the `multiagent_20261001` type, which is unavailable on Amazon Bedrock.

**Session thread.** An event stream that belongs to one agent and holds that agent's own conversation history. Context is isolated at this level.

**Primary thread.** The session-level event stream. The agent that the session runs reports its activity here. Other threads appear at runtime, either when that agent delegates or when a workflow run creates them.

**Shared resources.** Every agent in the session works in the same sandbox, on the same filesystem, with the same vault credentials. Separate threads mean separate histories, not separate files.

**Subagent.** An agent that receives a delegated task and reports back. Its thread is persistent, so a later follow-up message reaches a subagent that still has everything from its previous turns.

**Workflow run.** The background execution of a program that the agent writes to run many agents and combine their results. The agent cannot send follow-ups to a run's threads.

**Predefined agent.** An agent created beforehand and listed in `subagents.predefined_agents` or `workflows.predefined_agents`. It brings its own model, system prompt, tools, MCP servers and skills.

**Inline agent.** An unsaved agent, defined at the moment work is handed out by the session's agent or by a workflow. It takes its model, tools, MCP servers and skills from the agent that the session runs. Every subagent, and every agent in a workflow run, is either predefined or inline.